**Q: New to Claude Team. When I create a project it asks me about visibility. What are my choices?**

There are two starting options for a classic Claude project on a Team or Enterprise plan:

- **Public:** everyone in your organization can view the project and use it.
- **Private:** only members you invite can view and use it.

Pick Public for something the whole organization should be able to work from, such as a company style guide project. Pick Private when a few named people are enough. "Public" here refers to your organization's members. These choices assume your admin has left public projects and project sharing enabled. They don't apply to the new version of projects (beta), which is always private to its creator.